**When Claude Code reports "All tests pass"**

A bare report of passing tests gives you almost nothing to judge by. You could run the tests again yourself, but looking over what Claude already produced takes less time, and after an unwatched Claude Code session nothing else shows you what happened. So, no matter how the check was set up, request evidence from Claude: the exact command with the output it printed or, for a visual check, the screenshot.